`ModelContextProtocol` is the NuGet package that contains the Model Context Protocol (MCP) SDK for C#, and `Microsoft.Extensions.Hosting` is the .NET Hosting package. The C# quickstart weather server needs both. They are added after the project has been created with `dotnet new console`, using one `dotnet add package` command for each:

```bash
dotnet add package ModelContextProtocol
dotnet add package Microsoft.Extensions.Hosting
```